Olivia has just built the flow that lets customers of her menu-writing tool connect their Claude Console organizations and pay Anthropic directly. She invites 25 restaurant owners to try it, and one of them wants a $200 monthly cap.

Her OAuth app for linked billing (beta) isn't ready for that. A new app starts in testing, where only the test users she lists can link it, and the list holds up to 10 people. Each tester must set a monthly limit of $50 or less, so the $200 cap isn't possible yet. To open the app to everyone, Olivia publishes it. Unless her organization has invoiced billing, she verifies the app's domain, and Anthropic reviews the app before it's live. Until then, she picks at most ten owners for the trial.